**Claude tried to fetch a ZIP file and got `content_too_large`. I thought that error was only about PDF limits?**

PDF page and size limits are one cause, but there is a second. The Claude API's web fetch tool can retrieve content that is neither text, HTML nor PDF, and a ZIP archive is an example. For such content, the API estimates whether it fits in what remains of the context window. If the estimate says it won't, the fetch result can be a `content_too_large` error.

One exception applies: this check is skipped for fetches made from dynamic filtering, where Claude runs code to filter fetched content before it enters the context. Dynamic filtering needs `web_fetch_20260209` or later and works with Claude 4.6 and later models and Claude Mythos Preview.